A consulting firm's internal assistant has to deliver slide decks, spreadsheets and written reports. The developer's workaround is a long prompt stuffed with file-building instructions for every format, sent even when a user only asks a quick question.

Agent Skills on Claude Platform are built for this. A skill packages task-specific instructions and files, and Claude loads it when it is relevant to the task. Anthropic supplies pre-built skills that include `pptx`, `xlsx`, `pdf` and `docx`, which match the firm's formats, so the home-made instructions can give way to them.

On the Messages API, the request selects skills in the `container` parameter and includes the code execution tool, since skills run in the execution container. For a spreadsheet, the Python arguments are:

```python
container={"skills": [{"type": "anthropic", "skill_id": "xlsx", "version": "latest"}]},
tools=[{"type": "code_execution_20260521", "name": "code_execution"}],
```